**The agent that never received its data**

Marcus, a contractor integrating a vendor's expense API, let Claude write code that calls his functions. He assumed the code would reach the vendor unaided, so he removed his tool-handling branch. Now the agent halts without an answer.

The feature he is using is programmatic tool calling (PTC) on the Claude API, and it still depends on his application. When Claude's code in the code execution environment calls a tool, the response carries `tool_use` blocks and has the stop reason `tool_use`. The client runs those tools itself and returns the results. The Claude Cookbook PTC tutorial of November 24, 2025 shows this with `claude-sonnet-4-6` and the Python SDK.

Marcus restores the branch. For each block he runs the function, serializes its output as `content`, and replies:

```python
tool_results.append(
    {"type": "tool_result", "tool_use_id": block.id, "content": content}
)
# after the last block
messages.append({"role": "user", "content": tool_results})
```